Priya joined a company whose GitHub organization makes everyone sign in through the corporate identity system. On her first day she opened Claude Code, ran `/install-github-app`, picked the team's repository and got a warning before any setup began:

```text
Single sign-on authorization needed
<owner>/<repo> belongs to an organization that enforces SAML single sign-on, and your GitHub CLI token isn't authorized for it yet.
```

The warning comes from a check that happens first. Claude Code's `/install-github-app` wizard uses the GitHub CLI (the `gh` command) to confirm that Priya can access the repository she chose. GitHub refused because the organization enforces SAML single sign-on and her `gh` token hadn't been authorized for that organization. In Claude Code v2.1.273 and later, the wizard displays this warning together with the steps to authorize.